**Anatomy of an exam forecast in the law-student plugin**

The law-student plugin in Anthropic's claude-for-legal GitHub repository includes a skill called exam-forecast. It studies a professor's past exams and estimates what the upcoming exam is likely to emphasize. The forecast rests on two inputs joined together: the patterns found across earlier exams, and the syllabus for the current class.

Near the top of the template, before any analysis, the student sees how many past exams were analyzed, a sample-confidence rating, and caveats. The template's sample caveat concerns format: when one earlier exam was an open-book final and the upcoming one is closed-book, patterns carry over only in part.

A historical subject-weighting table comes next:

```markdown
| Topic | Past exam weight (avg) | In current syllabus? | Forecast weight |
|---|---|---|---|
| [topic 1] | [%] | [yes/partial/no] | [heavier / stable / lighter] |
```

Each row pairs a topic's average share of past exams with its presence in this semester's syllabus, then records whether its weight is expected to be heavier, stable or lighter.

The question-style forecast describes the shape of the exam along three lines. Likely format is a mix of issue-spotters, short answers and policy questions. Fact-pattern density is fact-heavy, sparse or mixed. Call style, meaning how the exam poses its questions, is one broad call, multiple specific calls or bullet sub-parts.

Two lists follow. "Professor hobby horses to watch" collects topics that the professor keeps returning to, along with trap patterns such as "hides jurisdictional issue in otherwise-clean facts". A second list names topics covered this semester but rarely tested, with the instruction that students should neither skip them nor over-weight them.